If Claude stops answering in a project's main conversation, you can restart that conversation. At claude.ai/code or in the desktop app, click the gear in the project header to open **Project settings**, go to the Advanced section, and use **Restart Claude**. This applies to Claude's Projects feature, a public beta on Pro, Max, Ultra, Team, and Enterprise in which Claude coordinates related tasks as threads.